Two "service unavailable" responses sit in the logs of a landscaping company's quote-drafting tool, and only one of them says how long to wait. The developer wonders whether they share a cause.

They don't. The Admin API requests for External Storage, the customer-owned storage of Enterprise Frontier Safeguards (beta), return two distinct 503 errors.

A 503 with no `error.details.error_code` means that Anthropic couldn't run its check on the bucket. The activate request can return it, and for Amazon S3 the attach request can too. Try again in a few minutes, and tell the Anthropic account team if it keeps happening.

A 503 with `authorization_check_unavailable` means that Anthropic's approval couldn't be checked at that moment. Attaching, registering or activating can produce it. It comes with a `Retry-After` header: wait that many seconds, then send the same request again.